A team lead at an insurance software vendor wants junior developers to see and confirm every use of a particular built-in tool, without losing the tool altogether. So far she has relied on telling them to watch closely.

Claude Desktop on 3P has a key for this, `builtinToolPolicy`. A tool set to `"ask"` requires approval on each call in Code sessions. That part of the key is always applied: it is passed directly to the Claude Code process, and user-level Claude Code settings or a separately deployed `managed-settings.json` cannot override it.

If she narrows the rule to certain arguments, the delivery changes. Argument-scoped rules such as `Bash(curl *)` are applied as managed policy instead, the other route by which the app passes configuration to Code sessions. She should not assume that such a rule carries the always-applied guarantee.